**Favicons and tilted phone shots give odd answers**

*Hobby project here. I send Claude Haiku 4.5 little 64 px icons and some crooked snapshots, and it sometimes describes things that aren't there. Bug?*

That is a known limitation of Claude's vision, Claude Haiku 4.5 included. It might hallucinate or make mistakes on low-quality images, rotated images, and very small ones under 200 pixels. Clear pictures that are not too blurry or pixelated give the best results.

When an interpretation seems wrong, work through three steps:

1. Check that the image is clear, high-quality, and correctly oriented.
2. Try prompt engineering techniques.
3. If the problem persists, flag the output in claude.ai with thumbs up or down, or contact the support team at support.claude.com.